Campaign numbers alone do not say what a business is aiming for or how much budget it may move. Facts like these fill the gap: a return on investment (ROI) target of 300%+, an industry benchmark ROI of 200-250%, enterprise customers worth 3x the lifetime value (LTV) of small and medium-sized business (SMB) customers, and a cap of 30% on budget that can shift. Putting current metrics, targets and benchmarks of this kind in the prompt is how a marketer gets helpful reallocation advice from Claude.